Ingrid looks after a nightly job that runs Claude Code to triage bug reports. Some nights the logs show 529 errors, which mean the request was overloaded, followed by retries that come sooner than she would like. She had thought about wrapping the whole job in her own sleep loop.

Claude Code has a setting for this. Version 2.1.292 (October 6, 2026) added the `CLAUDE_CODE_OVERLOADED_RETRY_BASE_DELAY_MS` environment variable. It sets a longer base delay for the backoff, the waiting between attempts, when Claude Code retries an overloaded (529) request. Ingrid sets `CLAUDE_CODE_OVERLOADED_RETRY_BASE_DELAY_MS` in the job's environment to the base delay she wants and skips the wrapper. The variable was introduced for overloaded (529) retries, and the machine running the job needs Claude Code 2.1.292 or later.